**Comparing two beta features of Claude Managed Agents: multiagent orchestration and outcomes**

Claude Managed Agents gained two public beta features on May 6, 2026, both offered through the API under the standard `managed-agents-2026-04-01` beta header. Anthropic presented the pair as ways to take on bigger jobs, but they address different parts of the problem. Multiagent orchestration divides the work, while outcomes checks it.

| | Multiagent orchestration | Outcomes |
|---|---|---|
| Central idea | Delegation to specialist agents | Grading against a rubric |
| Who is involved | A lead agent and its specialists | The agent and a separate grader |
| First step | The lead agent breaks the job into pieces | The developer writes a rubric for what success looks like |
| What follows | Each piece is handed to a specialist | The grader checks the output and says what needs to change |
| What is kept separate | Each specialist has its own model, prompt and tools | The grader has its own context window |

In multiagent orchestration, the splitting of the job is done by the lead agent. Because model, prompt and tools belong to each specialist individually, the agents handling different pieces do not have to be set up the same way.

In outcomes, the standard comes from the developer. The rubric is a written description of success, and the agent that produced the output is not the one that grades it. A separate grader compares the output with the rubric in its own context window and reports what needs to change, after which the agent takes another pass at the work.